**Q: Good news, I think: nearly every entry in our claude-for-legal gap tracker came back as "none". That means our policies are in great shape, doesn't it?**

Probably not. In the gap-surfacer skill of the regulatory-legal plugin in Anthropic's claude-for-legal repository, a `gap_type` of `none` does mean the policy already covers the requirement. Such entries are logged for the audit trail only and get no auto-reminder.

The skill says this value should be rare, though, and warns that "if most entries are `none`, the diff is probably running against the wrong policy." The diff is the comparison of a regulation against your policies that produces the tracker's gaps, so check which policy it was run against before treating the result as coverage.